`/resume` in Claude Code can open a background session (one detached from the terminal) that is still running, whether you select it in the picker or give its ID or name. Your current conversation moves to the background, and the terminal attaches to the running session. Pressing `←` on an empty prompt takes you to agent view, where the conversation you left is listed as well. Versions before v2.1.285 refused this request and told you either to open the session with `claude attach` or to stop it first.